**Skills inside a Messages request: whose retention rules?**

*The Claude Messages API is ZDR eligible, so passing `skills` or `mcp_servers` on `/v1/messages` inherits that. Right?*

It doesn't. Eligibility is set per feature. Agent Skills, whether reached through `/v1/skills` or through `/v1/messages` with `skills`, are not eligible for zero data retention (Legacy ZDR or the beta Enterprise Frontier Safeguards ZDR) or HIPAA readiness. Neither is the MCP connector (`/v1/messages` with `mcp_servers`). Skill data and MCP connector data are retained under Anthropic's standard policy.

MCP tunnels (`/v1/tunnels`), a research preview, are also ineligible for all three arrangements.

Don't rely on the API to block these features. Under ZDR, the data they handle sits outside your arrangement; under HIPAA readiness, don't send protected health information (PHI) through them.